Priya, a backend developer making her first open-source contribution, is adding a small helper function and a constant to a file that Anthropic's Python SDK customers import from directly. She does not want users to start depending on them, and she wonders how to mark them as off limits.

The CLAUDE.md contributor guide in the anthropics/anthropic-sdk-python repository covers this case. In a module users import from, such as `lib/tools/mcp.py`, only the names that make up the public API are spelled without an underscore, and `__all__` lists them. Everything else defined at module level there gets a `_` prefix: helpers, constants and TypeVars. Priya's helper and constant therefore both start with `_` and stay out of `__all__`.

There is one exception. Names that the module imports keep their own spelling, so she leaves the imports at the top of the file as they are.